**Reference: which database and which login for each SQL statement in a Kubernetes restore**

A restore of self-hosted Claude Managed Agents on Kubernetes uses two kinds of connection. Here `<database>` and `<role>` are the database and role named in the server's connection string, and `<database>_restored` holds the loaded backup. Run these statements only after the dispatcher, sandbox pods, and servers are stopped.

| Task | Connect to | Log in as | When |
|---|---|---|---|
| Rename both databases | `postgres` | database administrator | always |
| Rebuild planner statistics | `<database>` | `<role>` | always, after the rename |
| Delete the worker token key | `<database>` | `<role>` | if you replaced it since the backup |
| Pause scheduled deployments | `<database>` | `<role>` | backup from 0.20.0 or later |

The administrator moves the current database aside and then gives its name to the restored one:

```sql
ALTER DATABASE <database> RENAME TO <database>_upgraded;
ALTER DATABASE <database>_restored RENAME TO <database>;
```

A database that is in use blocks its rename. Close the connections that `pg_stat_activity` lists, such as those of a connection pooler, and repeat each failed statement.

The remaining statements run as `<role>`. Use the second and third only when their conditions apply:

```sql
ANALYZE;
DELETE FROM store_config WHERE key = 'worker_token_key';
UPDATE deployments SET paused = TRUE, next_run_at = NULL
  WHERE archived_at IS NULL AND NOT paused RETURNING id;
```

`ANALYZE;` may print warnings about system tables, which you can ignore. The `DELETE` removes the restored key that signs workers' tokens, and the server creates a new one when it starts. The `UPDATE` pauses each unarchived, unpaused scheduled deployment and returns the IDs, so keep that output.